**Setting a requester's per-user limit and approving the request in one call**

An organization that wants to grant a member's pending spend limit increase request does not need a separate call to write the new limit. A single Claude API call both stores a per-user spend limit for the person who asked, at whatever `amount` the caller supplies, and moves the request to the `approved` status. The call that does this is Approve Spend Limit Increase Request, sent as a POST to `/v1/organizations/spend_limit_increase_requests/{spend_limit_increase_request_id}/approve`.